Ingrid maintains a museum's lecture collection and is specifying an app that archives its Zoom webinars locally. She has seen that the token permissions for streaming and recording come in pairs, so she looks for two archiving versions as well and finds just one.

Her count is right. The classic OAuth scopes reference in the Zoom plugin, within Anthropic's knowledge-work-plugins repository, lists this scope, or named app permission, only in its admin form: `webinar_token:read:admin:local_archiving`. Its description is "View local archiving webinar token information", and its associated API is Get a webinar's archive token for local archiving.

By comparison, the reference shows `webinar_token:read:live_streaming` and `webinar_token:read:local_recording` alongside admin counterparts. No such non-admin entry appears for local archiving, so Ingrid writes the admin scope into her specification. The API returns an archive token by name, whereas the streaming and recording APIs name a join token.